**Our network tends to drop connections that look idle. Does the Anthropic Python SDK do anything about that at the socket level, and can I change it?**

It does. The Python SDK enables a TCP socket keep-alive option, and its purpose is to lessen the effect of idle connection timeouts on some networks. You don't have to turn it on yourself.

To override the setting, supply your own `http_client` option when you construct the client. The keep-alive reduces the impact of idle timeouts without promising to remove it, so the usual advice for long requests still holds: consider the streaming Messages API, and avoid a large `max_tokens` value on non-streaming calls.